**When does the browser toolset request fail? A guide by timing**

The Claude API returns `invalid_request_error` for several problems with the browser use tool (`browser_toolset_20260801`), a toolset whose member tools run in your own browser. The moment at which the error first appears narrows the search.

**It fails on the first request.** No tool results exist yet, so inspect the setup.

- On the toolset entry, remove `name`, `strict: true`, `input_examples`, entry-level `defer_loading`, and any code execution caller in `allowed_callers`. Client toolsets support none of these.
- In `configs`, the per-member settings, look for a key that isn't a member name, a field besides `enabled` or `defer_loading`, mixed `defer_loading` values among enabled members, or every member switched off.
- Elsewhere in the request, look for the `fine-grained-tool-streaming-2025-05-14` beta header, a `tool_choice` of type `tool` that names `browser` or a member, a duplicate browser toolset entry, or a different tool named `browser`.

**It fails right after a browser action went wrong.** Count the results. Each member `tool_use` from an earlier turn needs its `tool_result`, including calls your code skipped after the failure. Then check that no error result holds a `browser_state` block (the tab and state-change report), which is invalid when `is_error` is `true`.

**It fails after a new tab or a download.** Examine the block for zero or several `active: true` tabs in a non-empty list, a repeated `tab_id`, a `tab_opened` absent from `tabs`, two changes for one `download_id`, an undeclared field, or an oversized one.

**It fails only in long sessions.** Suspect images. Past 20 images in a request, earlier screenshots and `zoom` images included, a stricter per-image limit replaces the model's usual one. Toolset images are never downscaled for you, so shrink screenshots before returning them.